**Q: Setup steps for the Claude Skills Cookbook?**

Clone Anthropic's anthropics/claude-cookbooks repository and move into its `skills` folder, create a virtual environment (recommended), install the dependencies, configure your API key and launch Jupyter:

```bash
git clone https://github.com/anthropics/claude-cookbooks.git
cd claude-cookbooks/skills
python -m venv venv
source venv/bin/activate  # On Windows: venv\Scripts\activate
pip install -r requirements.txt
cp .env.example .env
# Edit .env and add your ANTHROPIC_API_KEY
jupyter notebook
```

On Windows, activate the environment with `venv\Scripts\activate` in place of `source venv/bin/activate`. The `cp` command copies the environment template to `.env`, which you then edit to add your `ANTHROPIC_API_KEY` before starting Jupyter. Once Jupyter is running, the Claude Skills Cookbook directs you to open `notebooks/01_skills_introduction.ipynb`.